**Q: I always run with `DO_NOT_TRACK` set. As I understand it, that means Claude Code can never pull my claude.ai skills into the terminal. Correct?**

That isn't correct for current versions. `DO_NOT_TRACK` and `DISABLE_TELEMETRY` do turn off feature-flag fetching, which a terminal session normally needs in order to sync skills from claude.ai without the `CLAUDE_CODE_SYNC_SKILLS` variable. On Claude Code v2.1.341 or later, though, a session that sets only `DISABLE_TELEMETRY` or `DO_NOT_TRACK` can still sync. You still need a `/login` sign-in with your claude.ai account. The exception ends if you also point `ANTHROPIC_BASE_URL` at a host other than Anthropic's, because that combination can't sync. `CLAUDE_CODE_DISABLE_NONESSENTIAL_TRAFFIC` is a separate variable that always stops syncing.